For a response free of the raw pages that Claude's finished code execution calls already processed, a Python SDK request defines web fetch like this:

```python
client = anthropic.Anthropic()

response = client.messages.create(
    model="claude-opus-5-6",
    max_tokens=4096,
    messages=[{"role": "user", "content": "List the key findings at https://example.com/research-paper"}],
    tools=[{"type": "web_fetch_20260318", "name": "web_fetch", "response_inclusion": "excluded"}],
)
```

The omission comes from `"response_inclusion": "excluded"`, which needs `web_fetch_20260318` or later. It doesn't lower token usage or remove results from direct or paused calls, and Azure-hosted Microsoft Foundry deployments don't support it.